**Slack drafts that appear without an approval**

Drafts can show up in a user's own Slack with no prompt from Claude, even after a scheduled run, on Claude Desktop on 3P 20.12914.0 or later. Only saving a draft is exempt; sending stays under the usual approval rules. Turning `mcpWriteToolsAlwaysAllowEnabled` to `false` isn't a full fix, since Auto mode gets no prompt from that key. The behavior occurs when Slack's own server lacks a policy entry for the drafting tool, so a prompt in all modes and scheduled runs comes from giving `slack_send_message_draft` the value `"ask"`.

```json
"toolPolicy": { "slack_send_message_draft": "ask" }
```